**Got the first reply from my self-hosted Claude Code test session. How do I send a second message and read the answer?**

Pass the session ID to `--cloud`:

```bash
claude -p "<message>" --cloud <session_id> --output-format json
```

The command posts a user event to the existing Claude Code cloud session and exits. Use the `session_id` printed when you created the session with `--environment`.

Read the answer the same way as the first one. In a test loop for a self-hosted environment (public beta, Team and Enterprise plans), the capture Stop hook on the runner writes the reply to `$E2E_REPLY_DIR/<session_id>.txt` once each turn completes. The hook appends, so both replies go into the same file, and your script waits for the follow-up's reply to appear there.